**`CLAUDE_CODE_SIMPLE_SYSTEM_PROMPT` when unset**

`CLAUDE_CODE_SIMPLE_SYSTEM_PROMPT` selects Claude Code's full system prompt or a shorter one with abbreviated tool descriptions, and leaving it unset makes the default depend on the model. Haiku 4.5, Sonnet 5, Opus 4.7, and earlier models in those families use the full prompt by default. Newer models use the shorter one. Setting the variable replaces this model-based default: `1` for the shorter prompt, or `0`, `false`, `no`, or `off` for the full prompt.